# `Make this change again later: <path> could not be updated, so it applies to this session only`

This Claude Code configuration warning tells you that a change took effect but will not last. Claude Code couldn't update the file at `<path>`, so the change is limited to the session you are in now. To have it beyond this session, you need to make the same change again later, as the first words of the message say.